An auction assistant has to tell the model the current high bid as a long chat goes on. The note is one sentence, and the developer wonders where in the Messages API request it belongs.

Placement decided the prompt cache outcome in Anthropic's October 20, 2026 test, which added 25 tokens to a cached conversation of about 101,000 tokens on Claude Fable 5.1, Claude Opus 5.5, Claude Sonnet 5.5, and Claude Haiku 5.5 (no tools, adaptive thinking, 5-minute cache, automatic caching):

- At the front or the end of the system prompt, nothing was read and all 101,000 tokens were written.
- As a mid-conversation system message, or at the end of the newest user turn, everything was read and only the new text was written.

The bid should therefore go at the end of the newest user turn or in a mid-conversation system message, leaving the system prompt untouched.